An event-planning company keeps a small database of which Slack channels have which Claude configuration packages attached, built by replaying change events. After a conference ends and its channel is removed, the database still lists three packages as attached to it.

The packages are Claude Tag Bundles, and the replay logic is waiting for events that never arrive. Removing a channel also detaches its Bundles, but the Activity Feed records no event for each Bundle. No `ccr_agent_proxy_profile_unbound` event appears for those three.

The fix is to treat `ccr_agent_deleted`, the event recorded when a channel or workspace is removed, as detaching them all. When the replay meets it, the code reads the agent ID in `agent_id` and clears every attachment stored for that ID. The Claude Tag API is in beta and available to Claude Enterprise organizations only.